A TypeScript project that holds its own connection to a Model Context Protocol (MCP) server, and passes that server's tools, prompts or resources to the Claude API, can skip manual type conversion by using the client-side MCP helpers. Setup takes both the Anthropic SDK and the MCP SDK, published as `@anthropic-ai/sdk` and `@modelcontextprotocol/sdk`:

```bash
npm install @anthropic-ai/sdk @modelcontextprotocol/sdk
```